While investigating slow responses, a developer learns that the chat loop edits an earlier message before every new Claude API call. No new session is needed to follow that up: the work can carry on right where the latency investigation exposed the problem. The same holds if the loop were trimming or reordering old messages, or altering `system` or `tools` between calls. The subcommand that `/claude-api latency-optimize` offers once for this situation, and runs on a yes, is `/claude-api preserved-thinking-migration`.